`/tax-prep`, the tax-prep skill in Anthropic's small-business plugin, takes two arguments. `--mode` accepts `quarterly`, `1099` or `both`, and `--year` defaults to the current year. When `--mode` is not given, it is inferred from the date: October through January defaults to `both`, and every other month defaults to `quarterly`.

```
/tax-prep --mode 1099
```

This call selects `1099` mode for the current year.